A backend engineer has his API key and his Google-generated mail password saved in a scratch note. He is guessing at variable names, trying things like a generic host and user setting, and would prefer the exact list.

Anthropic's Email Agent Demo, a sample email client powered by Claude and the Claude Code SDK, is configured for Gmail through five variables in its `.env` file:

```env
ANTHROPIC_API_KEY=your-anthropic-api-key
EMAIL_USER=your-email@gmail.com
EMAIL_PASSWORD=your-16-char-app-password  # NOT your regular password!
IMAP_HOST=imap.gmail.com
IMAP_PORT=993
```

He replaces the first three placeholders with his Anthropic API key, his Gmail address and his 16-character Gmail App Password, which must be used instead of the regular account password. The host `imap.gmail.com` and port `993` are entered as shown. These credentials sit in plain text, so the demo should only run locally on his personal machine.